**Many developers signing in from one address**

In a large organization behind NAT or a shared egress IP, many developers appear to a Claude apps gateway as one address. By default that address is allowed 30 requests per 600 seconds on the device-authorization endpoint, which is unauthenticated. Inference calls to `/v1/messages` aren't subject to this throttling, since the gateway's rate limits concern the device-grant sign-in flow alone. To give a shared address more room, raise the limit defined by `max` and `window_seconds` under `rate_limits.device_authorization` in `gateway.yaml`.